**Just checking my understanding: if I want a panel next to the video in a Zoom meeting, that's a "sidebar app," right? Which calls matter for it?**

That's right. According to the In-Meeting Apps guide in the Zoom plugin from Anthropic's knowledge-work-plugins repository, a sidebar app is a Zoom App shown as a panel alongside the meeting. The guide names two key APIs for it: `getMeetingContext` and `shareApp`. Both are called on the `zoomSdk` object imported from `@zoom/appssdk`, and the guide's meeting timer sample declares exactly this pair as capabilities:

```javascript
import zoomSdk from '@zoom/appssdk';

await zoomSdk.config({
  capabilities: ['getMeetingContext', 'shareApp']
});
```